# Four Ways to Begin Work in the Claude Code CLI

The Claude Code command-line interface is started with the `claude` command. What follows the command decides whether the work is interactive and whether it picks up an earlier conversation.

**Interactive sessions.** Typed alone, `claude` opens an interactive session. A quoted string after the command also opens an interactive session, and that string becomes the initial prompt:

```bash
claude
claude "explain this project"
```

**A query that exits.** The `-p` flag changes the behavior: Claude Code handles the query via the SDK and then exits. This form also processes piped content, so the output of another command can be sent in along with the query:

```bash
claude -p "explain this function"
cat logs.txt | claude -p "explain"
```

**The latest conversation.** The `-c` flag continues the most recent conversation in the current directory. The directory is part of the rule, so the flag is used from the directory whose conversation should continue. Combined with `-p` and a query, the continuation goes through the SDK:

```bash
claude -c
claude -c -p "Check for type errors"
```

**A particular session.** When the wanted session is not simply the newest one, `-r` selects it. The first argument is the session's ID or its name, and the second is the query:

```bash
claude -r "auth-refactor" "Finish this PR"
```

The forms `claude "query"` and `claude -p "query"` are easy to confuse because both take a prompt on the command line. The first starts an interactive session, and the second exits after the query.